The m5-onboard skill of the cwc-makers plugin, which provisions M5Stack ESP32 boards, offers three alternatives for Windows users who invoke esptool outside the skill or hit "esptool not found" errors from other tools. Any one of them is enough:

- Re-run the Python installer and tick "Add Python to PATH".
- Add `%APPDATA%\Python\Python3XX\Scripts` to PATH through System Properties → Environment Variables.
- Call esptool as a module with `python -m esptool ...`, which always works regardless of PATH.